`aws_s3_bucket_lifecycle_configuration.retention` is the resource in the Enterprise Frontier Safeguards (EFS) Terraform setup file that defines the lifecycle rules of a customer-held Amazon S3 bucket. Its rules must stay as written. Two kinds of deviation are caught: a bucket missing one of the required rules, and a bucket with an added expiry rule. Either one fails "Test setup", the check pressed in the Claude Console after the apply, or fails one of the later checks.